Checks come before teardown when one cluster or host leaves a Claude Enterprise MCP tunnel that other installs still serve. You first learn which installs have a certificate authority (CA) in common, relocate the CA when added hosts are staying, and test an install that remains. Only then is the departing install stopped, its tokens revoked, its CA revoked (provided nothing else relies on it), and its credentials deleted. These seven steps, in that sequence, make up the single-install removal procedure.